A developer at a freight brokerage is writing Terraform for the company's Slack workspace settings for Claude. All she has is the ID that Slack itself uses, `T01ABCD2EFG`, and she isn't sure it belongs in the resource's `id`.

It doesn't. In Anthropic's Terraform provider, the `anthropic_beta_claude_tag_slack_workspace` resource takes the workspace's Claude Tag ID, which starts with `slws_`. A data source of the same name finds that ID from Slack's own ID through `find_one_by`:

```hcl
data "anthropic_beta_claude_tag_slack_workspace" "main" {
  find_one_by = {
    slack_workspace_id = "T01ABCD2EFG"
  }
}
```

Inside the workspace resource she then refers to the result:

```hcl
id = data.anthropic_beta_claude_tag_slack_workspace.main.id
```

She never has to paste the `slws_` value by hand. The resource manages a workspace that is already set up, through the Claude Tag API, which is in beta for Claude Enterprise organizations only.